# Code review: hand-written routing in front of a LlamaIndex ReAct agent

**Context.** This Python change follows the Claude Cookbook's LlamaIndex ReAct agent tutorial (published March 2, 2024), with `llm = Anthropic(model="claude-opus-5-5")` selecting Claude Opus 5.5. `lyft_tool` and `uber_tool` are `QueryEngineTool` objects, which let the agent run retrieval over a document. They are named `lyft_10k` and `uber_10k` and cover each company's 2021 10-K filing.

**Submitted code**

```python
def ask(question):
    tool = lyft_tool if "Lyft" in question else uber_tool
    agent = ReActAgent.from_tools([tool], llm=llm, verbose=True)
    return agent.chat(question)
```

**Comment 1: let the agent select the tool.** The keyword check repeats work that the ReAct agent does itself. In the tutorial's recorded run, an agent holding both tools was asked about Lyft's 2021 revenue growth. It called `lyft_10k` a single time, left `uber_10k` alone, and answered.

**Comment 2: comparisons break.** "Compare and contrast the revenue growth of Uber and Lyft in 2021, then give an analysis" contains "Lyft", so this function would hide the Uber filing. Given both tools, the tutorial's agent queried `lyft_10k`, moved on to `uber_10k`, and merged the two results into one comparison with analysis.

**Comment 3: the call is right, but the return value is an object.** Passing a plain-language question to `agent.chat()` matches the tutorial. Callers that want the final answer text should get `response.response`.

**Suggested revision**

```python
agent = ReActAgent.from_tools([lyft_tool, uber_tool], llm=llm, verbose=True)

def ask(question):
    response = agent.chat(question)
    return response.response
```

For direct use in a notebook, the tutorial's display pattern works after importing `HTML` and `display` from `IPython.display`:

```python
response = agent.chat("What was Lyft's revenue growth in 2021?")
display(HTML(f'<p style="font-size:20px">{response.response}</p>'))
```